CodeWords, Agemo's AI workflow automation platform, takes a user from request to deployment inside a conversation. The user describes an automation in plain language, and CodeWords interprets the request, generates the necessary code and deploys it. To understand what the user wants to build, the platform combines Claude's code generation with surrounding context intelligence.